`performance-optimization.md` is the sample custom slash command in Anthropic's CLAUDE.md guide for Claude Code (November 25, 2025). It asks Claude to analyze code for performance bottlenecks and optimization opportunities, and its first two review areas are database access and algorithm efficiency:

```markdown
### Database & Data Access
- N+1 query problems and missing eager loading
- Lack of database indexes on frequently queried columns
- Inefficient joins or subqueries
- Missing pagination on large result sets
- Absence of query result caching
- Connection pooling issues

### Algorithm Efficiency
- Time complexity issues (O(n²) or worse when better exists)
- Nested loops that could be optimized
- Redundant calculations or repeated work
- Inefficient data structure choices
- Missing memoization or dynamic programming opportunities
```